Two colleagues maintain an agent that writes subtitles for a dance studio's class videos. One lives in a shell all day, and the other would rather read a run on a web page. They had started planning a small viewer of their own to suit both tastes.

Anthropic's `ant` CLI already covers both with one beta command, `ant beta:sessions connect`, which attaches to an existing Claude Managed Agents session. Its only argument is the session ID, and a flag picks the view:

```sh
ant beta:sessions connect sesn_011CZkZAtmR3yMPDzynEDxu7          # terminal view
ant beta:sessions connect sesn_011CZkZAtmR3yMPDzynEDxu7 --web    # Console session viewer, served locally
```

Without the flag, the transcript appears in the terminal, which must be interactive. With `--web`, the `ant` process serves the Console's session viewer from a local server and opens it in the browser. Neither form creates a session; the session must already exist.